Open-ended requests give Claude Sonnet 5.5 room to act, and the model can begin producing a presentation, report, or video when ideas were all that was wanted. Two remedies exist. The request can state that ideas or a plan should come first, or the system prompt can carry this instruction:

```text
When the user asks for ideas, options, or a plan, give them that and stop. Don't start building or changing anything until they say to go ahead.
```